A shortlist for a construction-bid drafting assistant is down to Claude Fable 5.2 and Claude Opus 5.6. Estimators revise a bid over days, so the developer wants stale messages folded into a summary while the newest answers keep their reasoning. She wonders whether either model would widen her hosting options.

Neither does. Her need maps to compaction and preserved thinking, a beta in the Messages API where the API writes the summary and thinking blocks in kept turns can remain valid. Both models have identical coverage for it: the Claude API, Claude Models on Google Cloud (Google managed), Microsoft Foundry (hosted on Anthropic) and Claude Platform on AWS. Both are absent from the lists for Amazon Bedrock and Microsoft Foundry (hosted on Azure). With either model, her requests carry the `compact-2026-09-04` beta header.